**Troubleshooting account briefs in Claude Cowork**

An account brief is a one-page sales summary that Claude Cowork writes about a target company.

**The Sales plugin isn't available.** If your admin manages plugins and hasn't made it available yet, skip it. A plain prompt describing the brief works with no plugin installed.

**The brief reads like a generic company profile.** Check whether your prompt lists the sections you want. Asking for what they do, what's changed, where we fit and three openers hands Claude the page structure at the start.

**The openers rest on facts that were equally true a year ago.** Add a time window. "In the last quarter" directs the research to recent filings, hires and news, which ties each opener to a live trigger.

**Public information leads and your own history is buried.** Name an internal source next to the public ones, for example Salesforce alongside the 10-K filing and LinkedIn. The brief then begins with where you left off and adds public signals afterward.

**Your call notes weren't used, or you can't find the result.** Confirm the working folder. Your last call notes, the saved 10-K and any internal account docs belong in one folder on your machine, with Claude pointed at it. Claude reads the files in place and saves the brief back to that folder.

**The voice isn't yours.** Put an example you like in the working folder, and Claude will follow its structure and voice.

**You don't know where to start reviewing.** Include "flag anything you're not confident about" in the prompt, then begin with the flagged items.